**We've set a custom tool to auto in Claude Managed Agents. My understanding is that our own code still has to enforce the server's verdict, since we're the ones executing the tool. Correct?**

That's correct. In auto mode for custom tools, a beta feature announced December 9, 2026, the server evaluates each call but your app still runs the tool. Before executing anything, read `evaluated_permission` on each `agent.custom_tool_use` event and act on its value:

- On `allow`, run the call.
- On `ask`, ask for approval.
- On `deny`, skip the call.

The tool runners and environment workers in the latest SDKs perform this check for you. Older ones can run denied calls, so update them first if you rely on them.